**Q: I keep hearing "Shadow AI" in meetings. What is it, and why does it matter if our agents are already locked down?**

A: In Anthropic's "Zero Trust for AI agents" guide, Shadow AI means employees adopting or using large language model (LLM) tools without IT's awareness or approval. The guide calls it a particular risk because such use bypasses every control in its Zero Trust framework. Securing your approved agents therefore doesn't cover it. The guide lists addressing Shadow AI in its Foundation tier, the entry level, as part of documented acceptable use and incident response policies.